Payhawk, a spend management plugin in the Claude marketplace, gives finance teams both management and monitoring functions. On the management side, teams can handle suppliers and purchase orders from Claude. On the monitoring side, they can watch budgets, balances and upcoming payments. The listing names these among the finance tasks that can be done without hopping between screens.